Developers moving between languages will find that the client library for the Claude API goes by a different package name in each one. A Go module fetches it by path with `go get github.com/anthropics/anthropic-sdk-go/v2`. A C# project adds it under a single capitalized word with `dotnet add package Anthropic`. A TypeScript project gets it from npm with `npm install @anthropic-ai/sdk`. These three packages are the Anthropic SDKs for Go, C# and TypeScript.